`'@completion'` appears in quotes, with `pwsh` as the shell argument, when the `ant` CLI for the Claude API generates its PowerShell completion script. Piping the output through `Out-String` and `Invoke-Expression` loads the completion:

```powershell
ant '@completion' pwsh | Out-String | Invoke-Expression
```

For completion that persists across sessions, append the script to the PowerShell profile:

```powershell
ant '@completion' pwsh >> $PROFILE
```